**Where Claude Code saves pasted and attached images**

In Claude Code versions after v2.1.274, an image you paste or attach is stored in an `images/` directory for that session, located under the temp directory governed by `CLAUDE_CODE_TMPDIR`. Through v2.1.274, attached images went under the home directory instead. Leftovers from other sessions in that older location are swept away early, before the `cleanupPeriodDays` retention period ends. The older location is `~/.claude/image-cache/<session>/`.